**Q: How big should `max_tokens` be for structured outputs on Claude Sonnet 5.5 at `low` effort? Now and then a call burns through the whole limit.**

That's a known pattern. With structured outputs at `low` and `medium` effort, Claude Sonnet 5.5 occasionally goes on thinking until it hits `max_tokens`. At `high` and above it almost never happens.

Size the limit from both sides. It must be large enough to hold the thinking plus the JSON, because thinking counts toward `max_tokens`. It should also be no larger than you're prepared to spend on a single attempt.

Then handle the outcome in code: any response with a `stop_reason` of `"max_tokens"` counts as failed and should be retried. That rule applies even when the text contains valid JSON.